**Full list, please: which analytics dimensions stay empty on Claude Platform on AWS?**

Seven of them. In the beta Usage and Cost Analytics API, every row returned on Claude Platform on AWS has `null` for:

- `user_profile_id`
- `claude_tag_category`
- `claude_tag_user_id`
- `agent_id`
- `environment_id`
- `deployment_id`
- `session_id`

The last four are the Claude Managed Agents dimensions. Both `/v1/organizations/analytics/usage` and `/v1/organizations/analytics/cost` are available on this platform, but since these fields never hold a value there, a report can't attribute tokens or spend to an individual agent, environment, deployment, session or user profile through them.